An operations engineer has been handed a Zoom Rivet app built on the multi-client example from the Zoom plugin's rivet-sdk skill, in Anthropic's knowledge-work-plugins repository. He needs to know which ports it will listen on and how to change them without editing code.

The example gives each client its own port, read from an environment variable with a fallback:

```javascript
const CHATBOT_PORT = Number(process.env.RIVET_CHATBOT_PORT || 4001);
const TEAMCHAT_PORT = Number(process.env.RIVET_TEAMCHAT_PORT || 4002);
```

`ChatbotClient`, which handles chatbot commands, receives `port: CHATBOT_PORT`. `TeamChatClient`, which makes Team Chat API lookups, receives `port: TEAMCHAT_PORT`. If he sets neither variable, the chatbot client listens on 4001 and the Team Chat client on 4002. To move them, he sets `RIVET_CHATBOT_PORT` or `RIVET_TEAMCHAT_PORT` in the environment, and `Number(...)` converts the value before it is passed as the `port` option.